**The parser that expected a bare list**

Amara, a junior developer at a publishing house, wrote a script to loop over her organization's chat projects. She assumed the reply would be a plain list. Her loop finds two items instead of the dozens she expected.

She is calling the Get Chat Project Usage endpoint of the Claude API (`GET /v1/organizations/analytics/apps/chat/projects`), which serves Claude Enterprise organizations and needs a key with the `read:analytics` scope. A successful 200 response is a JSON object with two top-level fields. `data` is an array of per-project activity rows. `next_page` is the cursor, an opaque marker for fetching the next page of results. A shortened response looks like this:

```json
{
  "data": [
    { "project_id": "project_id", "message_count": 0 }
  ],
  "next_page": "next_page"
}
```

Amara changes her loop to iterate over `data` and reads `next_page` separately.